**Telling Claude which request an output belongs to**

Your calendar function has returned `{"event_id": "evt_123", "status": "created"}`, and Claude needs both that data and a link to the call that produced it. The link is the `id` found on the `tool_use` block in Claude's response, copied into `tool_use_id`. The data goes into `content`, serialized with `json.dumps` in Anthropic's Python example. Together with a `type` field, these make up a Claude API `tool_result` block.

```python
import json

result = {"event_id": "evt_123", "status": "created"}
answer = {
    "type": "tool_result",
    "tool_use_id": block.id,  # block is the tool_use block being answered
    "content": json.dumps(result),
}
```